**The life of a merchant change, in order**

In Anthropic's anthropics/commerce-agents repository, the merchant agent's writes are staged until a person approves them. The modules of the `merchant_agent` package (`merchant-agent/core`) each handle part of that sequence.

**Before staging.** The agent works with records defined in `types.py`: listings, snapshots and series, `DataLimitation`, alerts, issues, pricing context, campaigns and drafts, along with `MerchantSessionContext` and `MerchantSessionState`. Where the store cannot supply a figure in a snapshot or series, the value is `None` with a `note`. The `MerchantBackend` interface in `backend.py` offers 8 reads.

**At staging.** `MerchantBackend` has 5 `stage_*` methods, and `types.py` defines the `StagedChange` type. The function `check_guardrails`, from `changes.py`, runs for the first time here. That module also holds `ChangeLedger`, which is kept in memory.

**While the change waits.** The backend exposes `get_pending_changes`. The preview is built in `enrichment.py` from the staged record, and the text of the staging reminder is stored in `gates.py`.

**At the decision.** The backend's `apply_change` and `discard_change` methods cover the two outcomes, and `gates.py` holds an apply gate and a discard gate. When a change is applied, `check_guardrails` runs a second time, so a change that is staged and then applied meets the guardrail check twice.

Beyond those two gates and the reminder, `gates.py` contains listing and campaign provenance and the options hold, under which a family listing is priced and restocked per variant.